Import and export, found under Settings in Claude Desktop, is where an import from Claude for Government Web begins. Select Import, then Sign in to Claude for Government Web, then Sign in. Claude shows a one-time code and opens a browser tab; enter the code there and approve the request, using your work account if asked to sign in. Back in Claude, check that the email shown is yours, select Fetch export, and wait for the download. Then select Continue, review what will be added, select Import, and finish with Done.